A part-time accountant for a Web3 game studio sees two odd things on her report of balance mismatches. One token has a dash where the dollar figure should be, and another shows an on-chain balance below zero. Later she asks about a single coin and gets no rows.

All three cases have rules in the `tres-recon-gaps` skill of the TRES Finance plugin for Claude Code. The skill computes the fiat gap as the token gap multiplied by `fiatValue.unitPrice`. When `unitPrice = 0`, it shows "—" for the fiat gap while the token gap still displays.

A negative `historicalBalance`, the balance that the ledger's `calculatedBalance` is compared against, is displayed as-is and flagged visually if extreme. When an asset filter yields zero rows, the skill informs the user with the message "No gaps found for [assets] on [date]".